**Q: The live transcription status values in the Windows Zoom Meeting SDK just run 0, 1, 2, 3 in order, correct?**

Not quite: the fourth value is 10, not 3. The `SDKLiveTranscriptionStatus` enum, as shown in the Zoom plugin's Windows Meeting SDK captions guide, has four values. `Stop` is 0 and means not running, `Start` is 1 and means running, `User_Sub` is 2 and means the user is subscribed, and `Connecting` is 10. The status is passed to `onLiveTranscriptionStatus` on your `IClosedCaptionControllerEvent` listener when the live transcription status changes.

```cpp
enum SDKLiveTranscriptionStatus {
    SDK_LiveTranscription_Status_Stop = 0,    // Not running
    SDK_LiveTranscription_Status_Start = 1,   // Running
    SDK_LiveTranscription_Status_User_Sub = 2, // User subscribed
    SDK_LiveTranscription_Status_Connecting = 10  // Connecting
};
```